Community Moderator is a parallel track on the Model Context Protocol (MCP) contributor ladder in SEP-2148 (created 2026-01-15). The role is responsible for code of conduct (CoC) enforcement and community health. Its key privileges are moderation rights on community platforms and incident handling. Becoming a Community Moderator requires two things: Member status, which is the ladder's role for established, active contributors, and an appointment.